After turn 10 of a desktop agent, the final `tool_result` blocks of turns 8, 9 and 10 carry a cache marker; after turn 11, the markers sit on turns 9, 10 and 11. A fourth stays fixed behind the system prompt and tool definitions. That rolling layout is how `cache_control` breakpoints keep prompt caching effective in a Claude API computer use loop. Spreading them across turns is important, because several placed within one batch action (multiple calls from one turn) act as one while all counting toward the limit of four.